Explanation/Modeling, the fourth phase of a grades 9–12 science lesson in Anthropic's `k12-lesson-plan-creation` skill, runs 15 minutes and consists of sustained written explanation or formal model construction. Students might develop a mathematical model, construct a scientific explanation that cites quantitative evidence, or design a solution with engineering justification. Whichever form the work takes, the skill requires students to acknowledge a counterclaim or an alternative model.